**Computer use and prompt-based agent creation on Lindy**

Creating an agent from a simple prompt and native computer use are two capabilities that the AI automation company Lindy added to its platform, both powered by Claude. According to Anthropic's customer case study, the feature that turns simple prompts into agents is called Agent Builder, and the native computer use capability is named Autopilot.